**Q: Cleanup day. We have a few workspaces in Claude Models on Google Cloud (Anthropic managed) that nobody uses anymore. Can I archive them all, and where did the one nobody remembers creating come from?**

The mystery one is probably the Default Workspace. Setup creates your Anthropic organization with exactly one workspace, and that's its name. Any others were added afterward at **Settings > Workspaces** in the Claude Console. That same page is where you do your cleanup: you can archive or rename any workspace listed there, with the Default Workspace as the single exception. It can't be archived, and it can't be renamed either. If you need a new workspace later, you create it on that page too.